Three blog posts describe three slightly different ways to combine hashes in a tree, and a Rust developer at a ferry-booking service cannot tell which one Anthropic's signed access record follows. He wants to compute the checks locally from downloaded hashes.

The record is the Access Transparency transparency log, in beta for eligible customers and read through the Compliance API. Its Merkle tree algorithm and both proof algorithms come from RFC 9162 (https://www.rfc-editor.org/rfc/rfc9162), so that is the text to implement. An inclusion proof ties one event to the root hash in a checkpoint, the signed statement that commits to all entries so far. A consistency proof shows that the current log still extends an earlier checkpoint. Hash tiles are the primary interface, and a tlog-tiles client that supports ECDSA note keys can compute both proofs from them. The proof endpoints are a convenience.